"Client patterns" is the part of the `claude-api` Agent Skill aimed at code that talks to Claude Managed Agents (beta), Anthropic's hosted surface for stateful agents. It equips Claude with guidance on five topics:

- Lossless stream reconnect
- The `processed_at` queued/processed gate
- Interrupt handling
- File-mount pitfalls
- Credential handling